A hotel concierge chatbot logs only timestamps and guest messages. When a call to Claude misbehaves, the developer writes to support with "it happened around 3 p.m.", which doesn't single out one call among thousands.

Claude API responses include a `request-id` header, a globally unique identifier for that request:

```
request-id: req_018EeWyXxfu5pfWkrYcMdjWG
```

The developer should read this response header, store it in the log line for each call, and include it when contacting support about a specific request.

If the chatbot runs on Claude Platform on AWS, responses carry a second identifier as well. That platform adds an AWS request ID in the `x-amzn-requestid` header alongside the standard `request-id` header, so a response there has two IDs and the log can record both.